A monitoring job for a recipe-planning service asks the Compliance API whether the organization's Access Transparency log still builds on an earlier signed snapshot. Some nights the reply holds no proof hashes, and once a bug sent a negative number and drew an error.

Both outcomes follow from the rules for `from` on `GET /v1/compliance/transparency_log/consistency?from={size}`, an endpoint of the beta transparency log for eligible customers. A checkpoint is the log's signed commitment to its entries, and it carries a tree size. The valid range for `from` runs from 1 through the latest checkpoint's tree size.

If the latest tree size is 1207, then `from=1207` yields the empty proof, while `from=0`, `from=-3` and `from=1208` each return `400`. The job should expect the empty proof whenever its held size equals the latest size.